Parentheses or no parentheses: that is the syntax question when fetching the error type string, such as `"authentication_error"`, from a failed Claude API request. Four SDKs need none, because Python, TypeScript, Ruby and PHP expose a property spelled `.type`. The other two with this accessor use a method call and a slightly different name, which is `.errorType()` for Java and `.Type()`, with a capital T, for Go.